# Troubleshooting: a programmatic tool calling continuation fails

**Applies to:** programmatic tool calling on the Claude API, where Claude calls your tools from code in a code execution container (tool version `code_execution_20260120` or later). A *continuation* is the Messages request you send to deliver tool results after the API pauses on a programmatic `tool_use` block.

**Symptom:** the continuation is rejected, or Claude's paused code doesn't resume.

**Check the container ID.** The paused response has a `container` field with an `id` such as `container_xyz789`. Reusing a container is normally your choice, but while programmatic calls are pending the ID is mandatory and the API refuses a request that omits it. In the Python SDK, supply it as `container="container_xyz789"` in `client.messages.create(...)`.

**Check the last user message.** Nothing but `tool_result` blocks may appear in it. A `text` block placed beside the results breaks this restriction, so remove it.

**Check the tools.** Compare `tools` with the array from the original request; they should match. Dropping the code execution tool leaves the paused code unable to continue. Whatever you send here also becomes the set of definitions available to Claude and to the running code until the turn ends.

**Count the results.** One pause can hold several pending programmatic calls. Answer all of them in a single user message, one `tool_result` each, and do the same at every later pause.

**Check the IDs.** A result points at the tool call, such as `toolu_def456`. It does not point at the code execution `server_tool_use` block, such as `srvtoolu_abc123`:

```json
{
  "role": "user",
  "content": [
    {
      "type": "tool_result",
      "tool_use_id": "toolu_def456",
      "content": "[{\"customer_id\": \"C1\", \"revenue\": 45000}]"
    }
  ]
}
```